To learn who keeps changing security sign-offs in claude.ai, a developer at an online travel agency takes a nightly snapshot and diffs it against the day before. The diff shows that something moved, but never who moved it or at what time.

The Compliance API Activity Feed fits this job. For Security posture, the claude.ai page that compares settings with Anthropic's recommended controls, the feed answers what changed, when, and who changed it. It records an activity, also called an event, when someone attests to a control (records a statement about it), changes an attestation, or clears one.

One gap matters for the design. When an attestation ends automatically, the feed records an activity only sometimes. The developer can use the feed for people's actions, but should not read a missing activity as proof that an attestation is still in effect.